**Finishing a long document without regenerating it**

Asking again for a very long document after it gets cut off produces a new document, when what the developer wanted was the missing ending of the first one. The Claude API has a beta feature for this case. The interrupted turn pauses, the response can include a resumption token, and a follow-up request with that token continues the same response on a supported model such as `claude-sonnet-5-5`. The feature is called Resumable Messages, and it uses the beta header `resumption-2026-10-08`.